A designer at a comic-publishing startup likes to rate her experience in the Claude Console and leave comments, sometimes pasting in lines from unreleased scripts. The developer who set up the company's encryption key searches the settings for a switch to stop this and finds none.

There is no such switch. Claude Console feedback, meaning the ratings and comments that members choose to send with the **Feedback** option, is encrypted with Anthropic's key, even in an organization that uses customer-managed encryption keys (CMEK) on Claude Platform. Some features that store data under Anthropic's key can be turned off in **Settings**, but no setting turns this one off.

Because sending feedback is each member's choice, the developer can tell the team that whatever goes into **Feedback** falls outside the CMEK key.